**Q: I keep hearing about AI for coding, but I look after our non-technical teams: legal, marketing and support. What are groups like mine supposed to pilot?**

Anthropic's Enterprise AI Transformation Guide gives use cases for all three. Legal departments automate contract review, draft standard documents and synthesize research from multiple sources. Marketing organizations use AI for content creation, campaign optimization and cross-channel performance analysis. Customer support teams deploy intelligent chatbots while building AI-enhanced product features. These three functions sit on the guide's list of key and popular pilot areas, together with engineering and finance. Anthropic's advice is to choose a few clear pilots where AI can deliver meaningful improvement instead of transforming every function simultaneously.